**Q: What happens in brand discovery if one of the platforms comes back with nothing at all?**

An empty result triggers three steps in the discover-brand skill of Brand Voice, Tribe AI's plugin for Claude Cowork. When a platform returns zero results, the skill tells Claude to try broader queries, such as "marketing" or "sales". Claude should also check whether the platform is actually connected and authenticated. The gap then gets noted in the discovery report, the skill's write-up of its findings, because the skill regards the absence of content on a platform as useful information in itself.